"Can I just let everything through?" asks a developer at a wind-farm maintenance company. Claude can't reach the turbine-log server, and the proxy's log says `IP validation failed`.

That message comes from `mcp-proxy` in the Claude Enterprise MCP tunnel stack. IP validation is the proxy's defense against server-side request forgery, and either allowing `0.0.0.0/0` or using `disable_ip_validation` removes it. Validation should stay on.

The developer first confirms that the address is legitimate. Here it belongs to a Kubernetes Service range outside RFC 1918, the standard private ranges. The narrowest range covering it goes into `upstream.allowed_ips`, together with every private range that other servers use, because the list replaces the defaults.

```yaml
upstream:
  allowed_ips:
    - 10.0.0.0/8
    - 100.64.12.0/22
```

These lines are merged under `gateway.config` in `values.yaml` (Helm) or at the top level of `config/mcp-proxy.yaml` (Docker Compose), and the change is applied.